Parsing a Messages API reply into a narrow typed struct and serialising it again loses every field the struct leaves out. That loss matters in a client such as the Rust MCP (Model Context Protocol) chatbot from the 2026-07-28 tutorial, which sends each assistant turn from `claude-haiku-5-5` straight back on the following request. The blocks must come back to Claude exactly as Claude sent them, and one field that has to stay intact is the `signature` on a thinking block.